**Cowork project setup choices are not permanent**

A user setting up a workspace for a stream of work in Claude Cowork can simply pick whichever starting option makes setup easiest, because the connectors, instructions and working folder all remain editable afterward, whenever the user likes. The options (an empty start, a folder on the computer, or an existing project) are chosen after opening **Projects** in the sidebar and clicking **New project**.